**Porting note: from the Messages API advisor tool to a Claude Managed Agents advisor**

Teams that already use the advisor server tool on the Messages API (`advisor_20260301`) will find the same idea in Claude Managed Agents (beta). An advisor is a model that the session's primary thread consults mid-turn for guidance. It is set as the `advisor` member of the agent's `multiagent` block, `{"type": "enabled", "model": "<model id>"}`.

*What carries over: readability.* The advisor model decides whether the application can read the advice, and it decides the same way on both surfaces. A model that gives plaintext results to the Messages tool gives readable text content to a session client. A model that gives redacted results there, such as Claude Opus 5.6 (`claude-opus-5-6`), produces `[{"type": "redacted"}]` as the message content on every client surface. The placeholder hides the text from the client only, and the agent reads all of the advice server-side. The advisor's thinking is not surfaced under either policy.

*What moves: delivery.* Stop looking for `advisor_tool_result` blocks. Advice reaches the primary thread as an `agent.thread_message_received` event.

*What disappears: settings.* The member has two fields, `type` and `model`, and it has no `max_uses`, `max_tokens` or `caching`. Dropping `caching` does not mean giving up the cache, because the platform applies prompt caching on the advisor side automatically.

*Where cost shows up.* A consultation is charged at the rates of the advisor model. An agent on `claude-sonnet-5-6` advised by `claude-opus-5-6` therefore pays Claude Opus 5.6 rates for each consultation. The tokens are reported in the usage of the advisor thread and are included in the session's totals as well.